**What `400` covers in the Plugins API**

`400` from the Plugins API signals invalid input, an operation that does not apply to the plugin or marketplace, or a query parameter the endpoint does not recognize. An organization that is not Claude Enterprise also gets it, with `this endpoint is not supported for this organization type`. Requests that do not send the `ce-plugins-2026-09-01` beta face extra causes: a missing or invalid `anthropic-version` header, an unrecognized beta, a beta the organization lacks access to, or two betas in conflict.